**Decision guide: which components does a Cowork plugin need?**

In its Component Planning phase, Anthropic's create-cowork-plugin skill (knowledge-work-plugins repository) has Claude match the user's needs to four component types for a Claude Cowork plugin.

- **Does it need specialized knowledge loaded on demand, or user-initiated actions?** Plan skills. Examples include domain expertise, reference schemas, workflow guides and deploy, configure, analyze or review actions.
- **Does it need an external service, such as a database, API or SaaS tool?** Plan an MCP server.
- **Are there autonomous multi-step tasks, such as validation, generation or analysis?** Plan agents, which the skill marks as uncommon.
- **Should something happen automatically on certain events?** Plan hooks, marked as rare, to enforce policies, load context or validate operations.

Claude records the result in a plan table that keeps rows for rejected types, as the Agents row does in the skill's sample:

```
| Component | Count | Purpose |
|---|---|---|
| Skills | 3 | Domain knowledge for X, /do-thing, /check-thing |
| Agents | 0 | Not needed |
| Hooks | 1 | Validate writes |
| MCP | 1 | Connect to service Y |
```

The user confirms or adjusts this table before Claude proceeds.

More choices follow in the design phase. A planned MCP server needs a type: stdio for a local server, SSE for a hosted server with OAuth, or HTTP for a REST API. Claude also asks about the authentication method and the tools to expose. A planned hook needs its events (PreToolUse, PostToolUse, Stop, SessionStart, etc.), its behavior (validate, block, modify or add context), and a choice between prompt-based, meaning LLM-driven, and command-based, meaning a deterministic script.